**`onError` (TypeScript) and `onFallback` (PHP) in the Claude refusal fallback middleware**

These callbacks are options of the beta client-side refusal fallback middleware, and each belongs to a single Claude SDK.

`onError`, in TypeScript, is called when a streamed refusal reaches your code. Its `kind` is `no_credit_token`, `chain_exhausted`, or `request_failed`. By default it logs the error.

`onFallback`, in PHP, is called before each retry. It receives the refused message, the fallback list entry, and that entry's index. It has no default.